**My multi-tool token estimate comes out low**

*I budgeted 974 extra input tokens for the text editor tool on Claude Opus 4.8, then added the bash tool to the same request. Does 974 cover tools in general?*

That number belongs to one tool only. It is the additional input for `text_editor_20250728` on Claude 4.7 and later models and Claude Mythos Preview; Claude 4.6 and earlier models use 745. When a Messages API request carries the text editor tool together with other Claude tools, count the additional token usage of every tool in that request.

For your setup, start from the base tokens, add 974 for the text editor tool, and then add the figure for the bash tool, which lets Claude run shell commands. Repeat that last step for each further tool you include.